**We weren't caching before this Claude latency project. If I switch it on early, how do I make sure it still gets a proper check?**

Caching is the first lever to settle in a measured latency search on the Claude API. Take one representative request shape and time it cold against cached, repeating the timing. If you keep caching, it becomes part of the baseline, the setup that every later configuration is compared with.

That timing has shown seconds only, so caching still has to meet the eval. Because your search is what turned it on, the first pass over the eval tasks carries one baseline without caching. The uncached baseline is required only where the search itself enabled caching.